**Access review memo: what Anthropic receives under Claude CMEK on Azure Key Vault**

**Subject.** Access granted to Anthropic when a customer-managed encryption key (CMEK) in Azure Key Vault is used with Claude Platform or Claude Enterprise.

**Identity.** Access goes to a single multitenant application, named `anthropic-cmek-client-us`, with client ID `8635ae1a-3e5d-44e8-a4ed-e0f614466f87`. These published values are the only ones to use. An ID or name received by email or chat must never be granted access.

**Permissions.** The assigned role is **Key Vault Crypto Service Encryption User**. It allows the application to read the key's metadata and to wrap and unwrap other keys with the key. No Microsoft Graph permissions are requested.

**Scope.** The assignment is made on the individual key, not on the vault. The portal path is to select **Keys** in the vault, open the key itself, go to its **Access control (IAM)** tab, and click **Add > Add role assignment**. From there, the **Role** tab takes the role above, the **Members** tab takes `anthropic-cmek-client-us`, and **Review + assign** completes the grant.

**Audit trail.** The vault needs a diagnostic setting for the `AuditEvent` log category. If none exists, Anthropic's operations on the key leave no audit trail.

**Rights needed to make the grant.** The administrator must be able to create keys in the vault and assign RBAC roles on it. Creating the application's service principal in the Entra tenant also takes Application Administrator, Cloud Application Administrator, or an equivalent custom role.